**Q: My understanding is that Zoom's `iq_conversation:write` scope also lets you read conversations, not just change them. Have I got that right?**

You have. The Zoom plugin's classic OAuth scope reference, `classic-scopes.md` in the anthropics/knowledge-work-plugins repository, lists five read APIs under `iq_conversation:write` alongside its write APIs. They are List conversations, Get conversation information, Get conversation interactions, Get conversation content analysis, and List scheduled meetings. The admin variant, `iq_conversation:write:admin`, carries the same five. These sit next to the Zoom IQ write operations, such as adding a conversation by file ID or download URL and deleting a conversation by conversation ID.